**That big warning box in the ip-legal send mode is just a formality, isn't it? I can give it a blank acknowledgment and get my Word file?**

No. The box is Step 7 of send mode in the cease-desist skill, part of the ip-legal plugin in Anthropic's claude-for-legal repository. The skill calls it the "loud gate," and it is headed "BEFORE THIS DRAFT GOES ANYWHERE". Claude is told to display it verbatim before presenting the draft cease-and-desist letter in chat or writing the .docx.

The skill requires the user to engage with the gate and says that "a blank acknowledgment is worse than no gate." It instructs Claude not to write the .docx or mark the draft as ready without that explicit engagement.